A support engineer at a file-sharing company notices that uploads fail only when customers send very big files. She isn't sure whether that observation is worth including when she asks Claude for help, since she has no idea what causes it.

The `/debug` skill of the Engineering plugin, which Anthropic publishes in its knowledge-work-plugins repository on GitHub, advises users to include context of exactly this kind. Its tip gives two examples, "This works in staging but not prod" and "Only affects large payloads", and says that such detail "narrows things fast".

Both examples state where a problem appears and where it doesn't. Her observation matches the second one, so she can pass it as the problem description:

```
/debug Only affects large payloads
```

She can then add the exact error message and anything that changed recently, which the skill's other tips recommend.